On her first week at a museum-exhibit design firm, a developer is asked to help run the company's research agents on its own machines. A colleague mentions that the firm was approved for this months ago, yet when she signs in she sees nothing about it.

What she needs is self-hosted Claude Managed Agents, which is available by request rather than to every account. A company without access asks its Anthropic account team. Her firm is past that step, so the fix is simpler: access belongs to a Claude Console organization, and members of an organization that already has it get it by signing in to the Claude Console at platform.claude.com and switching to that organization. She was most likely viewing a different organization. After switching, she reloads the page she was trying to read.